**Retrospective: two defects found when an Agent Skill moved off a Windows laptop**

This illustrative retrospective concerns an Agent Skill (a `SKILL.md` file plus bundled files for Claude) written on Windows and later used on a Unix system.

**Defect 1: a backslash path.** The instructions referred to a helper as `scripts\helper.py`. Windows-style paths cause errors on Unix systems, and this one did. The fix was `scripts/helper.py`, with `reference/guide.md` used for the reference file as well. Unix-style paths work across all platforms, so Skill authors should always use forward slashes, including on Windows.

**Defect 2: a script that gave up.** With the path repaired, the helper crashed on a missing input file. Its file-reading function had a single line of logic, `return open(path).read()`, which fails and leaves Claude to figure out the rest. That violates "solve, don't defer", the principle that Skill scripts handle error conditions instead of deferring them to Claude. The Python function was replaced:

```python
def process_file(path):
    """Process a file, creating it if it doesn't exist."""
    try:
        with open(path) as f:
            return f.read()
    except FileNotFoundError:
        # Create file with default content instead of failing
        print(f"File {path} not found, creating default")
        with open(path, "w") as f:
            f.write("")
        return ""
    except PermissionError:
        # Provide alternative instead of failing
        print(f"Cannot access {path}, using default")
        return ""
```

**Behavior after the change.** A missing file now produces a printed notice, a newly written empty file and an empty string as the return value. A file that the script lacks permission to open produces a different notice and the same empty string, with no file created.